**Q: I assumed updating a telemetry destination in the Claude API is a PATCH, and that the GET returns only its config. Is that so?**

Neither assumption holds. In the Claude API's beta Organization endpoints, a telemetry destination (a registered OpenTelemetry destination) is managed at one path with three methods:

```
GET    /v1/organizations/telemetry_destinations/{destination_id}
POST   /v1/organizations/telemetry_destinations/{destination_id}
DELETE /v1/organizations/telemetry_destinations/{destination_id}
```

Updates use `POST`, which changes the destination's settings, its state, or which workspaces it covers. The `GET` reads more than configuration: it also gives the destination's state and its most recent delivery results. `DELETE` removes the destination together with its workspace list.